**Q: When a shell command fails in Claude Code, how do I get the exit code and stderr separately in my hook?**

The exit code is easy to read, but stderr doesn't come separately. For Bash and PowerShell, a command that ran and exited gives your `PostToolUseFailure` hook an `error` string whose first line is `Exit code N`. Any output the command produced follows as one block, with stdout and stderr interleaved:

```json
"error": "Exit code 1\nError: Cannot find module 'express'"
```

Don't assume that first line always exists. If Claude Code could not start the shell process itself, the payload may hold a bare failure message with no exit-code line, so your handler needs a path for that case.